An engineer adapting an AI research workflow for her firm worries that early search results will be lost or blurred by the time a long run reaches the writing stage.

The `earnings-preview-single` skill in the S&P Global plugin (anthropics/financial-services) handles this by writing to disk as it goes, which protects data from context window compression. After each Kensho Grounding `search` call, Claude is told to append the results immediately to `/tmp/earnings-preview/kensho-findings.txt`, not to wait until all searches are done. Each entry follows this format:

```
=== SEARCH: "[query used]" ===
DATE_RUN: [today's date]
CATEGORY: [estimates|analyst_ratings|risks|news|sector]

FINDING_1: [key finding or excerpt]
URL_1: [source URL from search result]
SOURCE_1: [publication name, date if available]
```

The header records the query, the date it was run and one of five categories. Every relevant finding then gets its excerpt, URL and publication name, with the date if available.